**Decision guide: changing, retiring or talking to a Claude Managed Agents agent in Java**

Three different needs lead to three different calls in the beta namespace (`client.beta()`) of the Anthropic Java SDK. An *agent* is the reusable object that holds the model, system prompt and tools, and a *session* is started from an agent that already exists.

*The agent's standing instructions should change.* Use an update. Each version of the agent object is immutable, so an update that changes something produces a new version and leaves the old one as it was. Pass the agent ID first, then params that contain the current version and the fields to change.

```java
import com.anthropic.models.beta.agents.AgentUpdateParams;

var updatedAgent = client.beta().agents().update(agent.id(), AgentUpdateParams.builder()
    .version(agent.version())
    .system("You are a helpful coding agent. Always write tests.")
    .build());
```

*The agent is being retired.* Archive it by ID. The response's `archivedAt()` is an optional value, so it has to be unwrapped.

```java
var archived = client.beta().agents().archive(agent.id());
System.out.println("Archived at: " + archived.archivedAt().orElseThrow());
```

*There is a piece of work to hand over.* That is a user message, and it goes to the session as an event, addressed by the session ID.

```java
client.beta().sessions().events().send(session.id(), EventSendParams.builder()
    .addEvent(BetaManagedAgentsUserMessageEventParams.builder()
        .addTextContent("Review the auth module")
        .build())
    .build());
```

This last call has an ordering condition: open the session's event stream before making it, since the stream carries only events that occur after it opens.

| Need | Call | ID passed |
|---|---|---|
| New system prompt on the agent | `agents().update` | agent |
| Retire the agent | `agents().archive` | agent |
| Give a task | `sessions().events().send` | session |